**I figured a key rotation swaps the entry in `log_keys`, so I'd have to archive old public keys myself. Right?**

A planned rotation does not remove the old entry. On the Access Transparency transparency log (beta, Compliance API), the incoming key first appears in `log_keys`, the array returned by `GET /v1/compliance/transparency_log/keys`, before it has signed anything. Then comes the cutover: starting at some checkpoint, the new key signs new checkpoints instead of the key it replaces. Earlier keys remain in the array, which is why a checkpoint (the log's signed size and root hash) that you saved beforehand continues to verify. Advance listing describes planned rotations. A key that Anthropic adds beside the current one is listed after it starts signing.